`sec-default` is one of the seven mods that ship inside Claude Code, a mod being a plugin whose behaviour lives in a hooks module. It does two jobs. The first is keeping an organization's classic hooks, prompt content, managed settings, tool policy, permission rules and pinned environment out of reach of the plugins a person installs. The second is keeping those same installed plugins from running the model's call before that call is allowed.